Agent Platform is not where a Google Cloud project's buckets and keys for Enterprise Frontier Safeguards (EFS, in beta) get configured, even when EFS is being used on Google Cloud's Agent Platform. The configuration call is made on the Claude API. There, the Cloud Storage buckets are set for the project, along with Cloud KMS keys, which are optional. The interface that does this is the data controls API, also in beta, and using it requires Anthropic's approval among other prerequisites.